**Why a user's own Claude API setup stops applying in Claude Desktop**

Configuration that a user saved in Claude Desktop by setting up their own Claude API account is disregarded once an administrator's profile controls the app's configuration on that device. This is how Claude Desktop treats an earlier Claude API account sign-in under a managed profile. It holds only when the profile manages the configuration, which shows as a read-only **Developer > Configure Third-Party Inference…** window. A profile that leaves the window editable, such as one that sets only app-behavior keys, doesn't manage the configuration.